`Anthropic.Models.Beta` and `Anthropic.Models.Beta.Messages` differ by one segment and hold different things in the Anthropic C# SDK for the Claude API. The shorter namespace contains shared beta constants. The longer one, nested a level below, contains beta-endpoint types for `client.Beta.Messages.*`, including `BetaMessage` and `BetaRequestMcpServerUrlDefinition`. A file that refers to a shared constant as well as one of those types imports both.

```csharp
using Anthropic.Models.Beta;           // shared beta constants
using Anthropic.Models.Beta.Messages;  // BetaMessage, BetaRequestMcpServerUrlDefinition
```